What should happen when an internal Model Context Protocol (MCP) server accepts a tool call and never answers? In a Python worker for a Claude Managed Agents (beta) self-hosted sandbox, you can have the call turn into an error result. Set the limit on the MCP client when the worker opens its session at startup; the argument is `read_timeout_seconds`.

```python
async with (
    streamable_http_client(MCP_SERVER_URL) as (read, write, _),
    ClientSession(
        read, write, read_timeout_seconds=timedelta(seconds=60)
    ) as mcp_session,
):
    await mcp_session.initialize()
```